"Allow members to export their own data," once an Owner or Primary Owner turns it on for a Claude organization, lets users run their own export from Settings > Privacy. This works in Claude on the web and in Claude Desktop. Exports are not available in Claude for iOS or Claude for Android.